**How the LetsFG plugin approaches a flight search**

LetsFG is a plugin listed in the Claude marketplace under the title "Book the best flights or hotels." It compares flight and hotel options before the traveller pays, and it then makes the booking on the traveller's behalf. Its listing rests on two premises: the cheapest ticket is not always the cheapest trip, and the same hotel room is not the same price everywhere.

The flight side starts with an ordinary request. The user tells Claude what they want in plain words, and LetsFG takes over the search. According to LetsFG, that search reaches every airline in the world, low-cost carriers included, along with the major booking sites and travel agencies.

Next the plugin widens the geography. It looks at every airport in the departure city and every airport in the arrival city. It also considers split tickets, meaning two separate one-way fares, in cases where those two fares beat a single return fare.

The third step turns a fare into a trip cost. LetsFG adds bags, airport transfers and an Uber into the city, so that a low fare landing at the wrong airport does not fool the traveller.

At the end the results are narrowed. LetsFG describes its output as "three picks instead of three hundred." The three are labelled best overall, most convenient and cheapest, and each one is presented together with the reason it was chosen.